**A four-word prompt for better visuals**

```text
Make visuals look better.
```

This line belongs in the `user` message that requests visual work from Claude Opus 5.6, such as an artifact, webpage, 3D scene, illustration, or graphic. The model keeps such work simple unless asked for more, and the prompt asks for more. It improved most visuals, with illustrations and graphics gaining the most notably. The price was about 15–40 percent more output tokens and requests that took considerably longer.